**Q: If I run `/loop check whether CI passed and address any review comments` in Claude Code, will it keep going after the job is finished, or can Claude call it quits?**

Claude can end it. Your command has no interval, so it runs in self-paced mode, where Claude chooses the delay before each iteration. In that mode Claude can finish the loop on its own once the task is complete. It does so by calling the `ScheduleWakeup` tool with `stop: true`, which cancels the pending wakeup immediately. You can still stop the loop sooner yourself by pressing `Esc` on an empty prompt while it waits. A fixed-interval loop such as `/loop 5m` is handled differently: you ask Claude to cancel it.